**I'm new to this. If I use Cardboard in Claude, do I have to jump out to a separate editing program to see or finish the video?**

No. With the Cardboard app in Claude, watching, changing and exporting the edit all happen right in the chat. You start by describing the video you want. Cardboard then builds an edit from the material you give it, which can be clips, photos, recordings or a link. For example, you could upload clips from an event, describe the recap you have in mind, watch the result in the conversation, ask for changes and export it from the same place.